# Incident review: one approval that served two users

**System.** An internal tool built on the beta browser toolset class in the Claude Python SDK. It lets staff run a Claude browser agent with `javascript_exec` enabled. The incident is hypothetical.

**Background.** The toolset's `confirm` option takes a callable that the SDK invokes before each call that is about to run. `True` lets the call proceed and `False` refuses it. A toolset built without `confirm` asks nothing.

**What happened.** Dana approved a script on a dashboard page. An hour later, Raj's session ran the identical script on the same URL, and Raj saw no prompt.

**Cause.** The service called the `make_confirm()` factory once at import and passed the result to every toolset. The callable remembers approvals in a set:

```python
def make_confirm() -> Callable[[BetaConfirmContext], bool]:
    granted: set[tuple[str, str, str]] = set()

    def confirm(context: BetaConfirmContext) -> bool:
        ...
        if page is None or urlsplit(page).scheme not in ("http", "https"):
            return ask_user(question)
        key = (name, page, detail)
        if key not in granted and ask_user(question):
            granted.add(key)
        return key in granted

    return confirm
```

The key holds the member name, the page URL and the escaped input, and `ask_user()` is the application's own prompt function. Raj's call matched Dana's key in all three parts. A different script or URL would have prompted him, and so would a tab with no URL or a scheme other than `http` or `https`, because such a tab has no web origin and is asked about every time.

**Fix.** Every call to `make_confirm()` returns a callable with no approvals. The service now calls it once for each toolset and creates a separate toolset for each user.

**Remaining limit.** A `True` answer covers the page as the last state report showed it. The page can change before the call runs, and this fix does not alter that.